**Q: In the cloud environment I set network rules and was done. What limits outbound traffic once my agent's sandbox is self-hosted?**

Your own network policy does. With a self-hosted sandbox in Claude Managed Agents (beta), you operate the worker hosts, and controlling network egress is one of the duties that comes with that role. Session isolation shifts to you in the same way. A cloud environment gives each session a fresh Linux container on Anthropic-managed infrastructure, but on your worker hosts you have to keep sessions separated from each other yourself. Plan for both before running sessions on your machines. Anthropic's Security model page for self-hosted sandboxes has the detail.